# Decision guide: shared fallback or one upstream per team in the Claude apps gateway

Once upstreams in `gateway.yaml` carry a `groups` list (Claude Code v2.1.314 or later on every gateway replica), only members of those identity provider (IdP) groups can reach them, and that restriction also applies during failover. The remaining choice is whether any upstream stays open to everyone.

## Option A: keep an open upstream at the end

Suppose the file lists `bedrock-payments` with `groups: [payments-eng]`, then `bedrock-search` with `groups: [search-eng]`, then `bedrock-shared` with no list. A payments developer starts on `bedrock-payments` and falls back to `bedrock-shared`. A search developer does the same from `bedrock-search`. Someone in both groups goes through all three in file order, and someone in neither uses `bedrock-shared` only.

Choose this when a team should have somewhere else to go. For example, if a team's upstream refuses the requested model with a `403` of the kind that fails over, the gateway moves to the next upstream available to that team that serves the model.

## Option B: hold a team to a single upstream

Two conditions are needed. Every upstream must have a `groups` list, and no other upstream may name a group that the team's developers belong to.

This option has two costs:

- The team has no failover.
- A developer in no listed group gets the following error, and no provider is contacted:

```text
API Error: 400 you aren't in a group that can use this gateway. Ask your administrator to add you to one
```

Under Option B, that developer needs to be added to a listed group in the IdP. The other fix, adding an upstream without `groups`, returns the deployment to Option A.